# Troubleshooting: Claude Code memory stays high after compacting and restarting

**Symptom.** You ran `/compact`, restarted Claude Code, and memory usage is still high.

**Action.** Capture a heap snapshot, which is a record of the JavaScript (JS) heap, to find out what is holding the memory. In the session, enter:

```text
/heapdump
```

The command menu doesn't list `/heapdump`, so type the whole name.

**Where the output goes.** Two files are written to `~/Desktop`. If there is no such folder, they go to your home directory.

| File | Contents |
| :- | :- |
| `<session-id>.heapsnapshot` | JavaScript heap snapshot |
| `<session-id>-diagnostics.json` | Memory breakdown |

Keep the `.heapsnapshot` file to yourself, and never attach it to a public issue.

**Read the printed summary first.** `/heapdump` prints a summary in the conversation with the total memory of the process, the part inside the JS heap, and the part outside it. Leak indicators are listed as well when there are any, for example a high rate of memory growth or an unusually high count of open handles. The summary states whether the JS heap or native memory accounts for most of the total. The snapshot captures only the JS heap.

**If most memory is JS heap.** Open Chrome DevTools, go to Memory → Load, and select the `.heapsnapshot` file. Sorting by retained size shows what is holding the memory.

**If most memory is native.** The snapshot can't show it. When you report the problem, include the leak indicators from the summary instead.